An agent that compares product specifications across many pages may need only the final comparison from the Claude API, with none of the page text. If code execution (code that Claude writes and runs) consumed a fetch result and finished within that same response, the fetch's nested `server_tool_use` block and result block can be dropped entirely. Other fetch results are unaffected. The switch is `response_inclusion`, which requires `web_fetch_20260318` or newer and is unavailable on Azure-hosted Microsoft Foundry deployments.

```json
{
  "type": "web_fetch_20260318",
  "name": "web_fetch",
  "response_inclusion": "excluded"
}
```